A reviewer opening a trade study memo should find the recommended option in line one, put plainly. The justification that follows should rest on the scored comparison of options already carried out, rather than building the argument again from nothing. These two requirements define the Recommendation and Reasoning sections of the decision memo specified by the trade-study-report skill, which belongs to the Claude for Manufacturing plugin.